**How to know whether a code generation prompt produces good outputs**

A good response from a code generation prompt might be defined as one that contains nothing but Python, JSON or regex with no explanation, is syntactically valid, and addresses the user's task directly with accurate code. Claude Academy's course on Claude with Google Cloud's Vertex AI labels these three requirements Format, Valid Syntax and Task Following. They are examples of evaluation criteria, which should be defined clearly first, ahead of implementing a code, model or human grader to score the outputs.